**`output-styles/<name>.md` in a Claude Code plugin**

`output-styles/<name>.md` is the default location for an output style that a Claude Code plugin provides. The file follows the custom output style format and carries `name` and `description` frontmatter. Users find it in the `/output-style` picker as `<plugin>:<name>`, alongside their own styles. The manifest key for this component is `outputStyles`, and setting it in `.claude-plugin/plugin.json` replaces the scan of the `output-styles/` folder.